**Why some requests lack the key header you set for a proxy**

After setting `X-Api-Key` yourself in the TypeScript or Go Anthropic SDK for Claude API version `2026-10-21`, expect two components to leave it out. Because each receives its own key, its requests exclude the TypeScript default headers `X-Api-Key` and `Authorization`, or the `X-Api-Key` set by hand in Go. These components are the environment work poller and the environment worker, named `environments.WorkPoller` and `environments.EnvironmentWorker` in Go.